**Troubleshooting: a Managed Agents session stays paused after a PHP client reconnects**

*Symptom.* A PHP client using the beta Managed Agents API reconnects to a session's event stream, and the agent makes no further progress.

*First thing to check: an unanswered call in the history.* A tool call whose `evaluatedPermission` is `ask` is paused until the client allows or denies it. The recommended reconnect routine lists past events, records their IDs and skips those IDs on the live stream so that nothing is handled twice. A routine that only records IDs never answers a call that paused before the reconnect. Any `ask` in the listed history that has neither a confirmation nor a result still needs a reply, sent the same way as for a live event:

```php
use Anthropic\Beta\Sessions\Events\ManagedAgentsUserToolConfirmationEventParams;

// $event is the paused tool-use event; approve() is your own function
$client->beta->sessions->events->send(
    $session->id,
    events: [
        ManagedAgentsUserToolConfirmationEventParams::with(
            result: approve($event) ? 'allow' : 'deny',
            toolUseID: $event->id,
        ),
    ],
);
```

The `approve()` function can ask a person or apply a rule, and it should deny when the run is unattended.

*Second thing to check: the exit condition.* A loop that breaks on every `session.status_idle` event leaves while the session is waiting for input. The break belongs behind a test that `$event->stopReason->type !== 'requires_action'`, with `$stream->close()` after the loop. With `requires_action`, the client stays on the stream and replies to each paused call at that call's event.

*Third thing to check: custom tools.* An `agent.custom_tool_use` event asks the application to run one of its own tools. Read the event's `evaluated_permission` before doing so. An `ask` has to be confirmed before the tool runs, while a `deny` is never run and never answered.